**Someone told me Vega scanned a billion CloudTrail logs in under a minute. Is that for real, or did they garble it?**

They had it right, going by the Claude case study on Vega. It reports that the Vega cyber defense platform completed a scan across more than 1 billion AWS CloudTrail logs, spanning 17 AWS regions, in 41 seconds. The comparison point given is a manual baseline of 30 minutes. The case study offers this scan as the basis for its claim that frontier AI on Vega's platform can reason across an entire environment rather than a sample of it.